If a Claude Enterprise organization wants to stop routing anyone to human support at Anthropic, so that every user gets AI support and nothing else, a Primary Owner or Owner switches off the Support contacts toggle. The off state covers the entire organization, leaving no member with a route to a human at Anthropic.